**Someone on my team claims Anthropic ran a mixed-effort router head to head against subagents and subagents won. True?**

Neither part holds. In Anthropic's coding benchmark on Claude Managed Agents (October 2026), sending some tasks to Claude Opus 5.5 at `low` effort and the rest to `medium` was a calculation: a straight line drawn between those two measured results, never an actual run. At equal cost, Claude Opus 5.5 with Claude Haiku 5.5 subagents passed 0.5 percentage points more than that line with a delegation prompt (interval 2.3 fewer to 3.2 more) and 1.1 more without one (1.2 fewer to 3.3 more). Both intervals include zero, so subagents landed neither above nor below the line, and splitting tasks by effort remains an alternative to them.